**I'm mapping Claude API endpoints to their return types for an internal wrapper. What does deleting an RBAC group give back, and is that endpoint beta?**

It returns a `BetaDeletedRBACGroup` object, and yes, Delete RBAC Group is documented in the beta section of the Claude API reference. The call is `DELETE /v1/organizations/rbac_groups/{rbac_group_id}`, and an example HTTP 200 body looks like this:

```json
{
  "id": "rbac_group_012rppKaSVsmTo6NqRDXQXNF",
  "rbac_group_id": "rbac_group_012rppKaSVsmTo6NqRDXQXNF",
  "type": "rbac_group_deleted"
}
```

Note in your wrapper that the RBAC Groups API works for Claude Enterprise organizations only, and that groups with source type `"scim"` (provisioned by an identity provider) can't be deleted via the API while a directory is connected.